A Cowork member in a Claude Enterprise organization may find that Claude cannot search the web in a local Claude Desktop session, even though the same member can search from Claude Code in the terminal. Under the HIPAA configuration, which places local Claude Code and Cowork sessions under the Business Associate Agreement (BAA), Cowork searching is off by default. An Owner enables it with the **Web search** setting under **Organization settings > Capabilities**. In both products the feature is marked Covered, so members may use it while processing protected health information (PHI).